**I'm building a little dashboard and only care about memory stores made during March. Do I have to download everything and filter it myself?**

No, the server can do it. The Claude API's beta List Memory Stores endpoint (`GET /v1/memory_stores`) takes two optional query parameters in date-time format. `created_at[gte]` is the lower bound: only stores created at or after that time come back. `created_at[lte]` is the upper bound: only stores created at or before that time come back. For March, set the first to the start of the month and the second to its end.

Both bounds are inclusive, so a store created at exactly `2026-03-15T10:00:00Z` matches when either parameter holds that timestamp. Since each one is optional, you can also send just one for an open-ended range.